`claude_code.safety_event` is an OpenTelemetry event that Claude Code, Anthropic's agentic coding tool, gained in version 2.1.307. One event is emitted for each tool call that was stopped, prompted or sent back. Five mechanisms can be behind it: a permission rule, auto mode, a safety check, a hook, or the sandbox.